A data scientist has a script that makes Claude Code ring the terminal bell. She adds a code that copies text to the clipboard, and now even the bell is gone.

Her script is a hook returning `terminalSequence`, the JSON field holding escape sequences that Claude Code emits for it. The field accepts a string of one or more allowlisted sequences, terminated with BEL or ST:

* OSC `0`, `1`, `2`: window and icon titles
* OSC `9`: iTerm2, ConEmu, Windows Terminal and WezTerm notifications, including `9;4` taskbar progress
* OSC `99`: Kitty notifications
* OSC `777`: urxvt, Ghostty and Warp notifications
* bare BEL

Anything else is rejected and the whole field is ignored. That covers CSI cursor and color sequences, OSC palette sequences, OSC 8 hyperlinks, OSC 52 clipboard writes and OSC 1337. Removing her OSC 52 clipboard write brings the bell back.